**I hand-write multi-turn conversations as test fixtures for Claude. To mirror production, should they include the one-turn system notes with `clear_at` set?**

In the middle of a fixture, such a note does nothing. A system message with `clear_at: "next_user_message"` (Claude Messages API beta, header `mid-conversation-system-clear-at-2026-08-21`) that has an assistant turn and a user message after it never renders. If the model should see the text, leave `clear_at` unset and it renders on every request. If it shouldn't, omit the message. Few-shot examples and transcripts from another system work the same way.

That choice exists only for history you write yourself. When you resend a conversation with the thinking blocks Claude returned, keep each message exactly as it was, including `clear_at`.